# Upgrade checklist: moving to `mcp-client-2026-11-21`

An application that uses the Claude Messages API's MCP connector (beta) with `mcp-client-2025-11-20` gets neither pinned tool lists nor images from tools. The middle version, `mcp-client-2026-09-15`, brings pinning only. To receive charts or screenshots from MCP tools, you need `mcp-client-2026-11-21`, which supports pinning and images, except images the API leaves out.

**1. Confirm that your platform accepts the header.** Each `mcp-client` header switches on its own version of the connector, and a request should carry just one. Beta headers for unrelated features stay as they are.

**2. Replace the old name instead of appending the new one.** If shared code still inserts `mcp-client-2025-11-20`, the request combines `mcp-client-2026-11-21` with another `mcp-client` header and fails with a 400 error. In the Python SDK the result should read:

```python
betas=["mcp-client-2026-11-21"]
```

**3. Remove index-based reads.** A response can now begin with `mcp_tool_listing` blocks, which report the tools a server returned. Code that reads `content[0]` should test each block's `type`:

```python
results = [block for block in response.content if block.type == "mcp_tool_result"]
```

**4. Handle both kinds of result content.** An `mcp_tool_result` block has `tool_use_id`, `is_error` and a `content` array. The `tool_use_id` equals the `id` of the `mcp_tool_use` block it answers. The array can now mix `image` blocks with `text` blocks.

**5. Review the servers you connect.** An image reaches Claude before your code can inspect it, and it can contain text meant to steer Claude, so connect only servers you trust.